# Startup Sequence of a Zoom Meeting SDK Bot on Linux

The Zoom plugin, a partner-built Claude plugin in the anthropics/knowledge-work-plugins repository, includes a guide called Meeting SDK Bot (Linux). Its complete resilient bot example is written in C++, and its `main()` function proceeds in eight steps: load the configuration, initialize the Meeting SDK, authenticate the SDK with a JWT, fetch meeting info and an OBF token from the REST API, join with retry, leave `StartRawRecording`, subscription and reconnection to SDK callbacks, run `bot.runEventLoop()` until the meeting ends, and clean up. An OBF token lets the bot join "on behalf of" a user.

Initialization fills an `InitParam` and exits if `InitSDK` returns anything other than `SDKERR_SUCCESS`. Authentication follows, using a JWT generated from the SDK key and secret, and the bot then waits for the auth callback.

```cpp
InitParam initParam;
initParam.strWebDomain = "https://zoom.us";
initParam.emLanguageID = LANGUAGE_English;
initParam.enableLogByDefault = true;

SDKError err = InitSDK(initParam);
if (err != SDKERR_SUCCESS) {
    cerr << "InitSDK failed: " << err << endl;
    return 1;
}

AuthContext authCtx;
authCtx.jwt_token = generateJWT(SDK_KEY, SDK_SECRET);

IAuthService* authService = CreateAuthService();
authService->SDKAuth(authCtx);
```

Two more exit points come after authentication. If either the meeting info or the OBF token returned by the REST API is empty, the program aborts with exit code 1. It does the same when `joinMeetingWithRetry` reports failure. That method takes four arguments: the meeting number, the meeting password, the OBF token and a display name for the bot.

```cpp
MeetingBot bot(config);
bool joined = bot.joinMeetingWithRetry(
    meetingInfo.number,
    meetingInfo.password,
    obfToken,
    "Transcription Bot"
);
```

When the event loop returns, shutdown happens in a fixed order: `bot.cleanup()` first, then `CleanUPSDK()`.